The smallest family group among the 16 models for Enterprise Frontier Safeguards (EFS) for customer traffic has two members on the Claude API and Claude Models on Google Cloud (Anthropic managed). A company that serves Claude to its own customers and offers them EFS through the Messages API beta on those platforms can pick either one. The family is Haiku, and the listed models are Claude Haiku 4.5 and Claude Haiku 5.5.